**What determines Claude's reach into a Statsig project**

How much Claude can do in a Statsig project is set by the user's access and the project's configuration, which together decide the tools that are available. The authorization itself is given when connecting: the user signs in to Statsig, picks a project, and chooses an access level. That authorized project access is what the Statsig connector on the Claude marketplace works with.